**Having Claude plan workflows without being asked**

Every morning Sofia opens Claude Code for large refactoring jobs and types the same request: plan this out as a workflow first. She wants that planning to start by itself.

The feature is ultracode. With it on, Claude plans a workflow for each substantive task instead of waiting to be asked. The Boolean `ultracode` setting starts sessions with it on:

```json
{
  "ultracode": true
}
```

Two conditions apply. Claude plans workflows only when dynamic workflows are enabled for Sofia and her model supports `xhigh` effort. If either is missing, the key alone won't produce workflow planning.

The key is unset by default, so ultracode is off until she enables it, and `false` also starts sessions with it off. User, project, local, and managed settings files all accept it.